**Design note: quarterly reporting with Claude Skills**

*Goal.* Each quarter, produce a financial workbook and an executive deck. The design adopts the approach of the Claude Cookbook notebook "Claude Skills for financial applications" (October 15, 2025): Anthropic Python SDK 2.0.0 or later, model `claude-sonnet-5-5`, beta Messages endpoint.

*Workbook.* Claude's Excel Skill generates multi-sheet workbooks that arrive with formulas, formatting and charts. It can cover Profit & Loss (P&L) statements, balance sheet analysis, cash flow tracking and KPI visualizations, which typically cost hours of manual work.

*Skill selection.* A list of skill dictionaries names the Skill, and the request carries that list in `container`. Below, `client` is an `Anthropic` client and `prompt` is the workbook description.

```python
skills = [{"type": "anthropic", "skill_id": "xlsx", "version": "latest"}]
response = client.beta.messages.create(
    model="claude-sonnet-5-5",
    max_tokens=4096,
    container={"skills": skills},
    tools=[{"type": "code_execution_20250825", "name": "code_execution"}],
    messages=[{"role": "user", "content": prompt}],
    betas=["code-execution-2025-08-25", "files-api-2025-04-14", "skills-2025-10-02"],
)
```

The notebook wraps this call in a helper, `create_skills_message(client, prompt, skills, prefix=...)`, where a `prefix` such as `"financial_dashboard_"` is applied to the downloaded files.

*Scope.* Every sheet serves one purpose: P&L, metrics or charts. The first version stays simple, and later versions enhance it step by step.

*Input format.* Data goes to Claude as JSON or CSV where possible, because structured data is more token-efficient than prose.

*Deck.* The prompt for the PowerPoint Skill (`pptx`) is organized by slide. After the slide count, it sets out titles, layouts such as two columns, column or line charts with their data values, and bullet text. A closing block gives the design, for example dark blue (#003366) headers and a clean, modern layout.